**Chunks that follow a document's own organization**

A markdown document with an opening line, a Medical Research header and a Software Engineering header can be split at those headers into three chunks, each matching how the document is organized. For Retrieval Augmented Generation (RAG), this gives excellent results as long as the formatting is consistent and the structure is guaranteed. Plain text files and documents with irregular formatting do not split reliably this way. Claude Academy's "Claude with Amazon Bedrock" course calls the technique structure-based chunking.